# How to Set Up Claude for an Insurance Reserve Review

These steps prepare the reserve review workflow from Claude Academy, in which Claude checks a reserve workbook in Claude Cowork before the work moves to Excel and Word.

**1. Confirm that your organization hosts an NAIC data source.** The NAIC connector in this workflow is your organization's own custom server, built on MCP (Model Context Protocol), run remotely and hosted by your team. Claude pulls prior filings and the latest state bulletins through it. The workflow assumes that such a server already exists.

**2. Have an Owner register the server.** This is a one-time step for the organization. The Owner opens Organization settings > Connectors, chooses Add > Custom > Web, and enters the server URL.

**3. Connect it and switch it on yourself.** Each user connects the server from their own connectors, then turns it on from the + menu in the conversation.

**4. Supply the files.** There are two routes. You can drag in the reserve workbook and the prior-year filing memo, or you can give Claude access to the valuation folder in the Claude desktop app.

**5. Install both add-ins.** You need Claude for Excel, where the workbook is fixed, and Claude for Word, where the filing narrative is written.

With setup finished, your first prompt can use both the files and the connector. The example's prompt includes these two steps:

```
Read the reserve workbook in the valuation folder and validate the formulas
Pull the FY24 filing and any new bulletins from NAIC
```